**The MCP tunnels quickstart**

The quickstart for MCP tunnels on Claude Platform is the shortest path to a working tunnel. It uses Docker Compose together with a sample Model Context Protocol (MCP) server. Anyone new to the feature, which is in research preview and connects a workspace to private MCP servers, should complete it and have a tunnel running locally before moving on to configure a production deployment.